**Four misconceptions about statuses and diff tags in a Claude API latency search**

A measured latency search compares many changes, called levers, on an eval of a Claude API workload. Its options table gives each lever a status, and each diff handed to the user carries a tag. Four beliefs about these labels are wrong.

**"I can word the status however fits."** The table's header is fixed at `Option | What it moves | Status | Result: seconds, quality, cost | Note`, and Status accepts four values only: kept, dropped, can't tell and not tried. Words such as "promising" or "skipped" are not among them.

**"Kept means measured."** Not by itself. A kept change is tagged *measured* once it has met the eval. Until it does, the tag reads *quality not checked*.

**"Only winners count as measured."** Dropped and can't tell follow the same rule as kept. A change that met the eval and lost, or whose outcome was unclear, is still *measured*; one that hasn't met the eval is *quality not checked*.

**"The tag is a separate judgment."** All three tags, *measured*, *quality not checked* and *proposed*, follow from the status. The status "not tried" always yields *proposed*. That status is also incomplete without its reason. If the current setup has caching switched on, the reason is "already in the baseline". A lever unsuited to the workload's shape gets "doesn't apply here", one that can't be used gets "not available", and one unlikely to save much gets "small expected gain".